**Message size limit on WebSocket (`ws`) MCP servers**

WebSocket MCP servers, which use the `ws` transport, received a message size limit in Claude Code 2.1.295 (October 8, 2026). After that change, a message over 16 MiB was no longer parsed, and it closed the connection. The other MCP transports in Claude Code already had this limit, so the release brought `ws` in line with them.